`kms:GenerateDataKey` lets S3 Inventory deliver its daily reports after an Amazon S3 bucket for Enterprise Frontier Safeguards (beta) on Claude Platform moves to a new key. Allow Amazon S3 to call it in the new key's policy, following the key policy in your setup file. Next, point the bucket's default encryption at the new key, identified by key ARN. That key has to satisfy the bucket key requirements for setups built with your own tooling, and these steps are for IAM roles you created that way.